**`web_search_20260209`, `web_fetch_20260209` and free code execution**

`web_search_20260209` and `web_fetch_20260209` are versions of the Claude API's web search and web fetch tools. Including either one, or a later version, in a request makes the code execution tool free for that request. Code execution tool calls then add no charges beyond the standard input and output token costs, which still apply.